# Worked Example: Tagging an Agent in a Claude Quickstart

Suppose a contributor to Anthropic's claude-quickstarts repository is changing the quickstart in the `chat-sdk` directory, and the change creates an agent with Claude Managed Agents. The repository's development guide, CLAUDE.md, determines what the contributor does next.

**Choosing the value.** Every Managed Agent created by a quickstart must have `metadata.anthropic_cookbook` set to `claude-quickstarts/<quickstart-directory>`. With the directory name filled in, the value here is:

```text
claude-quickstarts/chat-sdk
```

**Choosing the place.** Three locations are accepted: the `agent.yaml` file, `ant apply` frontmatter, or the `agents.create` call. The repository's maintainers rely on this tag to see which quickstarts people run.

**Checking the shape.** Imagine the contributor first typed `claude-quickstarts/Chat_SDK`. That version breaks the guide's instruction to use lowercase letters, digits and hyphens only. Nothing would flag the slip, because a value in another shape produces no error and is simply ignored for attribution. The contributor compares the value against the rule by eye and corrects it to `claude-quickstarts/chat-sdk`.

**Leaving sessions alone.** The contributor considers repeating the tag in session metadata and decides against it. A session inherits the tag from its agent, so there is nothing to add.

**Updating the changelog.** Finally, suppose one of the edited files has a copyright notice. Under the guide's legal rule, changes to such a file are entered in the CHANGELOG.md belonging to the same subdirectory, so the contributor adds an entry there.